Three business days is the window a recipient gets to acknowledge a litigation hold notice. After that, the hold does not lapse by itself: it stays in force until the recipient receives written notice that it has been released, and the recipient may be asked to reaffirm compliance periodically in the meantime. Those terms are written into the default hold notice template used by the legal-hold skill of the litigation-legal plugin in Anthropic's claude-for-legal repository.